Tomás maintains the backend for a bike-share service and has been asked to let Claude users look up station availability. He has never built this kind of integration and would prefer a guided session in his terminal over piecing the steps together alone.

The official `mcp-server-dev` plugin for Claude Code is made for this. An MCP (Model Context Protocol) server gives Claude access to a product or its data, and this plugin walks a developer through building, testing, and packaging one interactively. It uses the Claude docs as its reference along the way.

Tomás installs the plugin in Claude Code. It lives in the `anthropics/claude-plugins-official` repository on GitHub:

```
https://github.com/anthropics/claude-plugins-official/tree/main/plugins/mcp-server-dev
```

With it installed, he builds the station-lookup server with Claude's help, then tests and packages it in the same guided flow.